A Zoom bot joining on behalf of a user must tell apart a successful entry from a failure caused by that user not being there yet. The partner-built Zoom plugin's Linux Meeting SDK example reads `MEETING_STATUS_INMEETING` as success and sets `joinSuccessful`. When the status is `MEETING_STATUS_FAILED` and the result code equals `MEETING_FAIL_OBF_OWNER_NOT_IN_MEETING`, it sets `ownerNotPresentError`. Both checks happen in the callback `onMeetingStatusChanged`.

```cpp
void onMeetingStatusChanged(MeetingStatus status, int iResult)
```